**Project and location variables for Claude Models on Google Cloud (Anthropic managed)?**

*Setting up Claude Code for this. I remember `ANTHROPIC_VERTEX_PROJECT_ID` from before. Same variable? And do I have to give a location?*

It's a different variable. `ANTHROPIC_VERTEX_PROJECT_ID` is the project ID for Google Cloud's Agent Platform. For Claude Models on Google Cloud (Anthropic managed), Claude Code reads the Google Cloud project ID from `ANTHROPIC_GOOGLE_CLOUD_PROJECT`.

The location comes from `ANTHROPIC_GOOGLE_CLOUD_LOCATION`, and Claude Code puts it in the request URL. It defaults to `global`, so set it only when you want another location.

```bash
export ANTHROPIC_GOOGLE_CLOUD_PROJECT="<project-id>"
export ANTHROPIC_GOOGLE_CLOUD_LOCATION="global"
```

You also need the workspace ID in `ANTHROPIC_GOOGLE_CLOUD_WORKSPACE_ID`. It is required unless you run Claude Code v2.1.307 or later with the endpoint override `ANTHROPIC_GOOGLE_CLOUD_BASE_URL` set.